**Worked example: keeping an in-app helper fast on Claude Opus 4.8**

A scheduling app has two Claude API features that must respond quickly. One rewrites an event title. The other finds a meeting slot across several calendars and time zones. Both run on Claude Opus 4.8.

*Choosing effort.* The effort parameter exchanges capability for speed and cost. Title rewriting is brief, tightly scoped and not intelligence-sensitive, which is the kind of work `low` is reserved for. (`medium` serves a different need: reducing tokens in cost-sensitive cases at some expense of intelligence.) Claude Opus 4.8 follows effort levels strictly, most of all at the bottom. At `low` and `medium` it limits itself to what was requested, which benefits latency and cost.

*The harder feature.* Slot finding is moderately complex, and at `low` such tasks run some risk of under-thinking on Claude Opus 4.8. Raising effort would be the usual remedy, but the latency target keeps this feature at `low`. The developer adds targeted guidance instead:

```text
This task involves multistep reasoning. Think carefully through the problem before responding.
```

*Thinking.* On Claude Opus 4.8, thinking stays off by default. A third feature, a general chat panel, enables it with `thinking: {type: "adaptive"}`. The panel has a large system prompt, and the model thinks more often than the developer wants, which large or complex system prompts can cause. How readily adaptive thinking triggers can be steered, so the prompt gains this:

```text
Thinking adds latency and should only be used when it will meaningfully improve answer quality — typically for problems that require multistep reasoning. When in doubt, respond directly.
```

The developer then measures performance before and after the change.